**Decision guide: which `ant apply` to run in the Slack Managed Agents quickstart**

In the Slack × Claude Managed Agents quickstart (`managed-agents/slack` in anthropics/claude-quickstarts), the agent and its environment are defined as files, and the `ant` CLI's `ant apply` command turns them into resources. The agent is `agents/slack-assistant.md`, where the frontmatter is the configuration and the prose is the system prompt. The environment is `environments/slack-assistant.yaml`.

**Creating the resources for the first time?** Name both directories:

```bash
ant apply agents environments
```

The command shows its plan and creates the agent and environment only after approval. Their IDs are written to the lockfile, `claude-lock.json`.

**Changing the model, prompt or tools?** Edit `agents/slack-assistant.md`, then run the command with no arguments:

```bash
ant apply
```

A bare `ant apply` reconciles every file that the lockfile tracks. The result is a new version of the same agent.

**Wondering where the bridge finds the IDs?** The bridge, which is the server between Slack and Anthropic, loads them in `src/resources.ts`. That file reads `claude-lock.json` and falls back to `CLAUDE_*_ID` where the lockfile has no entry.

**Deciding whether to commit the lockfile?** The answer depends on the repository. The anthropics/claude-quickstarts repository ignores `claude-lock.json`, since every reader creates their own resources. For a project of one's own, the quickstart's README says to commit it.